Switching sort direction partway through a paginated Claude API listing means that the cursors already collected cannot be reused. A cursor created during a `desc` listing is not valid as the `page` value of an `asc` request, and the reverse also holds. The setting that each cursor is tied to is the `order` query parameter, which chooses ascending (`asc`) or descending (`desc`) results on list endpoints that support sorting.